At turn 3, a beekeeping advice app on Claude Mythos 5.1 rewrites one earlier message. The chat runs for ten turns, and the test log shows dropped reasoning on eight responses. The developer asks how many problems to put in the ticket.

The answer is one. Claude Mythos 5.1 has preserved thinking: the Claude API checks each replayed `thinking` block against the conversation that produced it, and an edit to earlier history invalidates the blocks after the edit. In `drop_block` mode the API drops such a block and reports it in `input_transformations`. Because later requests keep replaying the stale block, it fails each time.

One edit at turn 3 of a ten-turn conversation therefore yields entries on eight responses, yet the conversation has a single break. The ticket should record one break and its first-break turn, which is the number to compare against the app's code.